Imagine a support channel that an admin set up in Claude Tag long before anyone described it in Terraform. Its history offers no protection. If the Terraform resource for that Slack channel is destroyed, the channel leaves Claude Tag and loses its memory, sessions, settings, and other Claude Tag data, and nothing restores them. This holds for any channel represented by `anthropic_beta_claude_tag_slack_channel` in Anthropic's Terraform provider, which works through the beta Claude Tag API for Claude Enterprise organizations only.